Anthropic's forward deployed engineering (FDE) team judges a process step by step when deciding whether it needs an agent, because most real processes use a mix of solution types. A claim review, for example, usually has deterministic steps, a few judgment calls, and a lot of fetching and formatting in between. Where deterministic rules are enough, the team recommends writing code. It describes a common failure as building an agent for work that turns out to be fully deterministic once someone writes the rules down.